Workload Identity Federation is one of the authentication options open to users of the Anthropic Java SDK, in addition to a plain API key. `fromEnv()` can find a credential from federation, so the credential does not have to be set through `apiKey()` or `authToken()`:

```java
AnthropicClient client = AnthropicOkHttpClient.fromEnv();
```

An application that prefers to pass the credential itself can give the builder's `authToken()` method an access token, such as one that federation issues. A client with no credential at all gets a 401 error from the Claude API.